A business owner replying on a phone is the reason follow-up questions about thin job notes should stay few. After pulling out whatever the notes contain, Claude is instructed to ask directly about the missing items, and only the smallest set needed for the price to be real. In the sample case these are the square footage, whether existing ductwork is staying, and any known deadline. The rule, phrased as "Three questions, not a form," is the scrappy-notes guidance of the proposal-builder skill in Anthropic's Small Business plugin.